The cold-start-interview skill in Anthropic's product-legal plugin lists five closing steps after the practice profile is written. Claude shows the risk calibration table and asks whether it matches the user's sense of what blocks. It prompts the user to connect a research tool. It proposes a first pass on this week's launch calendar. It offers the launch-watcher agent, which watches the launch tracker and flags items likely to need review. Last, it explains how to change the configuration.